# Reference: which Claude Tag states are announced and which are silent

Claude Tag, Claude in Slack, explains some changes in its behavior and says nothing about others. A Claude organization, in the table below, is the account a company sets up for Claude. Each workspace where Claude runs is connected to one.

| Situation | What Claude does | What you see |
| :- | :- | :- |
| Many messages posted since Claude last posted in the channel | Can stop reading top-level messages and threads it isn't part of | No notice |
| No post from Claude and no @-mention for a while | Can stop reading in the same way | No notice |
| Slack Connect channel (shared with another company), default setting | Is off | No reply and no notice |
| Channel shared across workspaces of different Claude organizations | Won't reply | A refusal message |
| Channel shared across workspaces of one Claude organization | Replies with the organization's default access and settings only | A notice in the thread from time to time |

**The first two rows** hold under **Respond automatically**, the default option of a channel's **How Claude participates** setting, unless the channel is attached to on-call. To recover, mention `@Claude` in the channel. A person's mention gets through, and Claude reads the channel again after posting its reply. An app's or bot's mention also works, except where a bot's reply is blocked: when **Respond automatically** is off, or in a Slack Connect channel.

**The last row** assumes an admin hasn't turned Claude off for these channels. The repositories, instructions, and memory configured for the channel or its workspaces aren't used. Where guest access is restricted, the check for guest accounts comes first.